# Comparison: Close Days Versus Dependency Levels in the close-management Skill

The close-management skill in Anthropic's finance plugin (knowledge-work-plugins repository) describes the early close in two ways. A checklist groups tasks by day, and a five-level dependency map groups them by prerequisite. T+1 is the first business day after month-end, AP is accounts payable and AR is accounts receivable.

**T+1 and Level 1.** Six kinds of work appear in both: cash receipts and disbursements, payroll, AP accruals, intercompany posting, fixed asset depreciation and prepaid amortization. Level 1 tasks have no dependencies and can start immediately at T+1, and the level also lists bank statement retrieval. The checklist adds detail. Cash is recorded through month-end, AP accruals cover goods and services received but not invoiced, the payroll accrual applies if the pay period straddles month-end, and intercompany transactions are confirmed with counterparties. T+1 also includes confirming that all sub-ledger modules completed period-end processing.

**The bank reconciliation.** The checklist completes it on T+1 with the final bank statement. The map puts it in Level 2, where it needs cash entries and the bank statement.

**T+2 and Level 2.** The other Level 2 tasks, which depend on Level 1 being complete, match T+2 items, and the map supplies their inputs:

- Revenue recognition needs billing and delivery data finalized.
- AR subledger reconciliation needs all revenue and cash entries.
- AP subledger reconciliation needs all AP entries and accruals.
- FX revaluation needs all foreign currency entries posted.
- Remaining accrual journal entries need a review of all source data.

Three T+2 checklist items are not named in Level 2: deferred revenue adjustments, inventory adjustments (if applicable) and the start of balance sheet account reconciliations.